**Q: Claude wants to delete some files, but my user would rather have them archived. Can I say "not that, do this instead" from the Claude Agent SDK approval step?**

Yes: deny the call and put the guidance in the denial message. Claude reads that message and decides how to proceed based on the feedback. This Python `can_use_tool` permission callback catches `Bash` commands that start with `rm `:

```python
async def can_use_tool(tool_name, input_data, context):
    if tool_name == "Bash" and input_data.get("command", "").startswith("rm "):
        return PermissionResultDeny(
            message="User doesn't want to delete files. They asked if you could compress them into an archive instead."
        )
    if not await ask_user(f"Allow {tool_name}?"):
        return PermissionResultDeny(message="User declined")
    return PermissionResultAllow(updated_input=input_data)
```

The `ask_user` helper stands in for your prompt UI. In TypeScript's `canUseTool`, return `{ behavior: "deny", message }` with the same text. For a complete change of direction, send a new instruction through streaming input.